**Federated agent access** is the Claude Tag setting where an organization connects the systems Claude calls, such as a gateway, an AWS role, a Google Cloud identity or an authorization server. Its list of connected destinations is also the limit on where Anthropic sends the agent's signed identity token. Each destination learns the organization and agent IDs from the token, and when the request comes from Slack, the `slack_workspace_id` and `slack_channel_id` claims can pass along the workspace and channel IDs too.